`/miro-browse` and `/miro-diagram` are two of the custom skills in the Miro plugin for Claude Code, the plugin that connects Claude Code to a user's Miro boards. The `/miro-browse` skill explores a board and summarizes what is on it. The `/miro-diagram` skill handles diagrams, both creating new ones and updating existing ones.